**Q: I manage our Anthropic organization with Terraform. Is there a way to read back the list of Workspaces instead of hard-coding them?**

Yes. The Anthropic Terraform provider, installed from the source address `anthropics/anthropic` and currently in public beta, has a data source named `anthropic_workspaces`. It lists your organization's Workspaces and returns them in a read-only attribute list called `items`. None of its arguments are required. The five optional ones are `ids`, `include_archived`, `include_default`, `max_items` and `user_profile_ids`, so an empty block is a valid starting point:

```hcl
data "anthropic_workspaces" "all" {}

output "workspaces" {
  value = data.anthropic_workspaces.all.items
}
```

Because the provider is beta pre-release software, later releases may bring breaking changes that require updates to your configuration.